**Troubleshooting: the negotiated discount seems missing from Claude in Microsoft Foundry charges**

**What you see.** Your organization negotiated a discount with Anthropic, yet each Claude Consumption Unit (CCU) still costs $0.01 USD. The CCU is the unit in which Claude in Microsoft Foundry usage is invoiced through the Azure Marketplace.

**Cause.** The unit price never carries the discount. A CCU is fixed at $0.01 USD, so 100 CCU represent $1.00 USD of fees owed after discounts. The reduction shows up in the quantity: fewer CCUs are metered.

**How the quantity is produced.**

1. Anthropic rates your tokens in USD at the standard per-model, per-feature rates in its model pricing table.
2. The negotiated discount comes off that amount.
3. What remains is converted to CCUs at $0.01 USD each.

**Check it.** Suppose a workload used 50 million base input tokens and 10 million output tokens on Claude Sonnet 5.5, priced at $2 and $10 per million tokens. That rates at $100 + $100 = $200, or 20,000 CCU with no discount. With a hypothetical 15 percent discount the amount is $170, and 17,000 CCU are metered. Compare your own calculation against the metered count.

**Things that can confuse the comparison.**

- The Azure bill has one CCU line item, and Azure Cost Management shows aggregated CCUs, so add up all your Claude usage before comparing.
- Metering is pre-tax. The Azure Marketplace handles tax.
- Quantities are reported hourly while invoices are monthly. Payment is in arrears only, so there are no prepaid credits to offset the total.